`scope` on a Workload Identity Federation rule is the OAuth scope granted to the Anthropic access token that the rule mints. It defaults to `workspace:developer`, which carries the same access as a workspace API key. Certain products lock the scope when a rule is created from their flow. The create-tunnel modal for MCP tunnels is one case: its rules are scoped to `workspace:manage_tunnels`.